**Q: I'm pretty new to this. I've got my CITE-seq cells clustered after running totalVI, and I'd like to see which genes differ between two of the clusters. Where do I start?**

Ask the trained model directly with its `differential_expression` method. The totalVI reference in the scvi-tools skill of Anthropic's Bio-Research plugin compares two Leiden clusters (groups of cells produced by the Leiden clustering step and stored under the name `leiden`) like this:

```python
de_rna = model.differential_expression(
    groupby="leiden",
    group1="0",
    group2="1"
)
```

`groupby="leiden"` names the cluster labels to use, while `group1="0"` and `group2="1"` pick the two clusters being compared, written as strings. The result, `de_rna`, holds the RNA differential expression between cluster 0 and cluster 1.